**The `-fast` suffix and fallback on Microsoft Foundry**

`-fast` marks the separate model IDs that Claude fast mode has on Microsoft Foundry. Leave that suffix out of fallback targets. Whether the SDK's client-side fallback middleware or your own code retries a refused request, each fallback should name a deployment of a model different from the one that refused, and one without `-fast`.